Freeform, subtitled "Build Your Own", is one of the breakouts in Anthropic's agent-sdk-workshop repository (`anthropics/agent-sdk-workshop`). A breakout is a workshop exercise in which a participant configures and runs an agent. Freeform works as a blank canvas: it makes the workshop's full component library available, including its tool categories and sub-agents, and leaves the design of the agent to the participant. It is meant for people who arrive with a use case of their own already in mind.